Somebody has to review changes to a shared Claude Cowork plugin, rerun its evals once edits are made, and make the call on updating or retiring it. The recommended practice assigns all of these duties to a single named person for each shared plugin. It is one of a short set of habits that stop shared skill bundles from going stale, and it is summed up as "one owner."